Data, a plugin in the Claude plugin marketplace, covers four areas of analytical practice according to its listing: SQL best practices across dialects (the variants of SQL that different databases use), statistical analysis, data profiling and pre-delivery validation. The listing states the aim as helping users "turn raw data into clear stories for stakeholders."